A second-year engineering student named Devon has a sensor board due for fabrication next week. He suspects something in his KiCad layout is wrong, but he cannot say what the mistake is or which part of the board holds it. PCB Checker for KiCad, a plugin in the Claude marketplace, addresses both halves of that problem. According to its marketplace listing, Claude "runs KiCad's own rule checks, tells you what to fix and where." The checks come from KiCad itself, so Devon's design is tested with the rule checks of the tool he drew it in. Claude's part, as the listing describes it, is to run those checks and then report the needed fixes along with their locations. Devon can get the plugin through the "Add to Claude" button on its listing page.